Claude was the model that Blank Metal planned to build on from the start of its work on Wonda, Wondr Health's AI coach, and Wondr's team selected it for its empathy. "For a healthcare use case, we needed a model that could handle sensitive, emotionally loaded conversations with accuracy, empathy, and no hallucinations," the team said. Jason Dehler, Healthcare practice lead at Blank Metal, said Wondr needed "an AI coach that could stay clinically accurate and know when to hand off to a human."